**Method name on the analytics accessors**

*Python SDK. Found the usage and cost things under `analytics`. What do I actually call on them?*

Call `list`. In Anthropic's Python SDK, the beta Usage and Cost Analytics API has two accessors, and each one offers a `list` method:

- `client.beta.organization.analytics.usage.list`, backed by `/v1/organizations/analytics/usage`
- `client.beta.organization.analytics.cost.list`, backed by `/v1/organizations/analytics/cost`

Don't confuse them with the Admin API's older reports, `GET /v1/organizations/usage_report/messages` and `GET /v1/organizations/cost_report`. Those are legacy but still supported, and they are not in the SDKs, so they need raw HTTP. The `.analytics` accessor is also shared with the Claude Enterprise Analytics API, which is a separate API. The `usage` and `cost` accessors work for Console and Claude Enterprise organizations alike.